This Claude API message flags a field that the chosen thinking type does not allow:

```text
thinking.{type}.{field}: Extra inputs are not permitted
```

It is a 400 `invalid_request_error`, returned when a request sends `display`, `budget_tokens` or `block_binding` with the thinking type `"disabled"` or `"between_tools"`. Those two types turn thinking off. The fix is to send `type` alone in the `thinking` object, for example `{"type": "disabled"}`.